**Showing a component after an action runs**

An action in the anthropics/claude-agent-sdk-demos email agent can ask for a React component to be rendered by listing component instances in its return value. The specified TypeScript design makes this optional: an action with nothing to display returns just the mandatory `success` boolean and `message` string. It may also attach `data`, `suggestedActions` or `refreshInbox`. The field that holds the instances is `components`, added to the `ActionResult` interface.

```typescript
components?: ComponentInstance[];
```